A recipe-planning app runs a Claude Managed Agents assistant that remembers each household's tastes between conversations. One note says the family is vegetarian, which stopped being true last month, and the developer wants that single note gone without wiping the rest.

The notes live in a memory store, a workspace-scoped collection of small text files that persists across sessions. Each file is a memory with a `mem_...` ID, and the backend can remove one directly. In the Python SDK, the delete call takes the memory's ID first and the store's ID as a keyword:

```python
# mem: the memory to remove; store: the memory store holding it
client.beta.memory_stores.memories.delete(mem.id, memory_store_id=store.id)
```

The target is the ID, not the file path. Memory stores are in public beta under the `agent-memory-2026-07-22` header, which the SDK sets automatically on this call.